**Existing Anthropic RBAC group, not yet in Terraform. How do I bring it in?**

Import it by its ID. The `anthropic_rbac_group` resource of the Anthropic Terraform provider supports import, and the `terraform import` command can be used for it:

```shell
terraform import anthropic_rbac_group.example_rbac_group '<rbac_group_id>'
```

Replace the `<rbac_group_id>` placeholder with the ID of the existing RBAC Group. The address `anthropic_rbac_group.example_rbac_group` combines the resource type with a sample resource name, and it matches a block such as this one, in which "Engineering" is a sample group name:

```terraform
resource "anthropic_rbac_group" "example_rbac_group" {
  name = "Engineering"
}
```